# Design note: one script for answering review cases on AWS and Google Cloud

**Goal.** A shell script submits finished conclusions on compliance review cases, which are records of messages that Anthropic flagged and sent for review. It uses the beta Respond to Review Case endpoint and must run against Claude Platform on AWS and Google Cloud (Anthropic managed).

**What varies by platform.** The script switches the URL and the authentication options.

For Claude Platform on AWS:

```bash
URL="https://aws-external-anthropic.$AWS_REGION.api.aws/v1/compliance/review/cases/$CASE_ID/respond"
AUTH=(--aws-sigv4 "aws:amz:$AWS_REGION:aws-external-anthropic"
      --user "$AWS_ACCESS_KEY_ID:$AWS_SECRET_ACCESS_KEY"
      -H "x-amz-security-token: $AWS_SESSION_TOKEN"
      -H "anthropic-workspace-id: $ANTHROPIC_AWS_WORKSPACE_ID")
```

For Google Cloud (Anthropic managed):

```bash
URL="https://claude.googleapis.com/v1/projects/$ANTHROPIC_GOOGLE_CLOUD_PROJECT/locations/global/claudeOrganization/invoke/v1/compliance/review/cases/$CASE_ID/respond"
AUTH=(-H "Authorization: Bearer $(gcloud auth application-default print-access-token)")
```

Both branches share one call, where `BODY` is JSON such as `{"determination": "no_violation"}`:

```bash
curl "$URL" "${AUTH[@]}" \
    -H 'Content-Type: application/json' \
    -H 'anthropic-version: 2026-10-21' \
    -d "$BODY"
```

**Retries.** The script saves `BODY` and resends it unchanged when a reply is lost. A closed case whose response has the same field values answers 200 with no change.

**Errors.** The script reads `error.details.error_code` and stops on two values. A 400 with `case_closed` shows that the case was closed with a different response or with none; only the first response counts, and reopening isn't possible. A 403 with `case_reviewed_by_end_customer` shows that the caller's end customer reviews the case instead of the caller, so the script logs that case and moves to the next one.